An architecture firm saved an organization-wide rule requiring its own storage bucket for Claude workspaces. A week later, an engineer noticed that the older workspace behind the firm's building-code assistant still had its previous settings, and she suspected the save had failed.

That behavior is expected in Enterprise Frontier Safeguards (EFS), in beta on Claude Platform. **Policy for new workspaces** applies to new workspaces, and workspaces that already exist stay unchanged.

To change the older workspace, she turns on EFS for it directly. On the Data retention page of the Claude Console, she switches from **Organization** to that workspace at the top, selects the **Enterprise Frontier Safeguards** card, picks the bucket under **Sealed Safety Data storage**, optionally selects the firm's own key, and saves. Attaching a key is permanent. The Default Workspace can't use EFS, and a workspace that handles protected health information must not be moved to it.